**Troubleshooting: a plugin subagent ignores its hooks, MCP servers or permission mode**

*Symptom.* You installed a Claude Code plugin that includes a subagent. The subagent loaded automatically next to your custom ones, and it shows up in the @-mention typeahead under its scoped name, for example `my-plugin:reviewer`. However, the hooks, MCP servers or permission mode declared in its frontmatter have no effect.

*Cause.* This behavior is intentional. For security reasons, plugin subagents don't support the `hooks`, `mcpServers` or `permissionMode` frontmatter fields, and Claude Code ignores all three when it loads an agent from a plugin.

*If you use the plugin.* Copy the agent file into `.claude/agents/` for the current project, or into `~/.claude/agents/` for all your projects. The copy is a project or user subagent, so the plugin restriction no longer covers it.

When permissions are the only thing missing, you can instead add rules to `permissions.allow` in `settings.json` or `settings.local.json`. Consider the reach before you do: those rules hold for the entire session and are not limited to the plugin subagent.

*If you wrote the plugin.* Move the configuration out of the agent's frontmatter. Hooks belong in the plugin's `hooks/hooks.json`, and MCP servers belong in its `.mcp.json`. Their scope changes with the move, because both apply whenever the plugin is enabled rather than only inside the subagent.